**`POST /v1/messages` on a Claude Desktop on 3P gateway**

`POST /v1/messages` is the required endpoint of a self-hosted LLM gateway that serves as the inference provider for Claude Desktop on third-party (3P). It belongs to the Anthropic Messages API, which the gateway must implement. The endpoint needs to support two capabilities: streaming and tool use. A gateway that offers only one of them doesn't meet the requirement. By contrast, the `GET /v1/models` and `GET /api/oauth/usage` endpoints are optional.